A customer reported wrong totals on invoices, Claude produced a fix, and Lennart has no firm way to show his support team that the bug is gone. The tests are green, but they were written alongside the fix.

Claude Academy's AI-native SDLC playbook prescribes an order for bug fixes: the failing test comes first.

1. Ask Claude to reproduce the bug as a test, run it, and confirm that it fails for the reason you expect.
2. Commit that test.
3. Only then ask Claude to make it pass without editing the test.

A hook that blocks edits to test files during the fix enforces the restriction in step 3. The result is what Lennart lacked: a test that existed before the fix, and that the agent couldn't rewrite, is proof the bug is gone.